A screen-level workaround is the last of four build paths in the build-connector skill of Anthropic's Small Business plugin, used when everything else failed and the need is real. The skill calls it fragile by nature, because it breaks whenever the vendor changes its interface, which vendors do without warning. It is appropriate only when the data cannot be reached another way, the need is significant enough to justify the maintenance, and the owner understands it will break and roughly how often.